Spend limits on Claude Platform on AWS are monthly limits that you choose yourself, set below the spend cap of your usage tier and expressed in US dollars at list prices. Setting one requires the Admin role and is done in the Claude Console at `platform.claude.com/spending/spend-limits`. For the organization, use **Organization limit**. For a workspace, pick it from the dropdown menu under **Workspace limits**. In both places, click **Set limit** or **Adjust limit** beside **Monthly spend limit**.